The instagram-carousel-storyboard skill belongs to Instagram Posts Skills - Automations.app, a plugin in the Claude marketplace on claude.com. According to the plugin's listing, it plans or revises an Instagram carousel made of static images. The plan covers the sequence of slides, the copy for each slide, a visual system, continuity, a payoff and a clear next step.